The board of a software startup meets on Thursday, and its chief financial officer expects pointed questions: Are we over budget? Did we hire to plan? How fast is cash going out? Her figures are kept in Cube.

The Cube MCP server, available through the Cube Software listing in the Claude marketplace, lets Claude analyze financial performance in Cube. The listing names these analyses:

- budget vs. actuals
- forecast variance
- opex (operating expenses) by department
- revenue and margin by product
- headcount vs. plan
- cash burn

Her three questions line up with budget vs. actuals, headcount vs. plan, and cash burn. She can put each one to Claude after adding the plugin. According to the listing, Claude works directly on her governed Cube data, so the answers use the definitions, models and numbers that her finance team already trusts.